**Q: Which tools does the Descript plugin expose to Claude for bringing media in, editing it, and getting it out?**

Descript's listing in the Claude marketplace names these tools for that side of the work:

```
prompt_project_agent
transcribe_audio_video
import_media
import_drive_media
import-claude-motion-from-url
create_social_clips
publish_project
export_transcript
export_timeline
```

Note that `import-claude-motion-from-url` is written with hyphens, while the others use underscores. The listing also includes a further set of tools, such as `search_drive` and `list_jobs`, that relate to the Descript drive, projects, and jobs.